**When did Haiku 5.5 come out, and is it still labeled active?**

Claude Haiku 5.5 was released on October 7, 2026, and its lifecycle status is Active (latest). On the Claude API you call it with the model ID `claude-haiku-5-5`. Anthropic built it for high-volume, latency-sensitive work, including classification, extraction, routing and subagent tasks. If you track lifecycle status for several models at once, Anthropic's Model deprecations page gives the status and retirement commitments for every Claude model.